An eval soundness check is the step of confirming that an evaluation suite works correctly before relying on its scores. An eval is a set of test cases, a harness that runs them and a grader that scores the outputs. Developers building on the Claude API use one to decide which model, prompt or configuration is better. The soundness check comes before that decision because a broken eval does not announce its failure. It still returns numbers that look confident, and those numbers point in the wrong direction.